When a US tile or vinyl flooring job arrives as a full spec list, a finish schedule or a bid package, the whole thing can be priced through a plugin for Claude. The claude.com marketplace listing for that plugin puts it as "Price whole spec lists, finish schedules and bid packages". The plugin described there is Flume, which covers ceramic and porcelain floor and wall tile along with vinyl flooring.